Long-running research can be a few prompts instead of a custom project, Anthropic says, when Claude walks a developer through configuring Claude Managed Agents. Claude Code offers a direct command for that walkthrough:

```
/claude-api managed-agents-onboard
```

The plain-language route is the request "Build a deep research agent for my industry," which works in any tool that has the claude-api skill available.